# Troubleshooting: Amazon Bedrock rejects the model during a Claude Code session

**Symptom A: a message begins `Switched to <fallback> because <model> is not available`.**
Amazon Bedrock refused the session's model as unavailable to your account, and Claude Code moved the session to another model. You can carry on working. If you configured a fallback model chain, Claude Code switches to your configured fallback instead.

**Symptom B: the request fails and nothing switches.**
With no fallback model chain, failure is expected in cases that include these:

- The session runs on a pinned model or on an application inference profile ARN.
- The session hasn't left the specific Sonnet or Opus version it started on, for example through `--model`.
- Your last `/model` choice in this session was a specific non-default Sonnet or Opus version, such as Opus 4.8.
- Claude Code tried other models and none was available.

A `403` response appears as "AWS authentication failed". To recover when the model is unavailable, run `/model`, highlight a model that your account can use, and press `s`. That switches the current session.

**Symptom C: the administrator re-enabled a current default model, but a new session doesn't use it.**
At startup, Claude Code checks that your account can use the models it plans to run. When those checks find a model that the account can't invoke, Claude Code can remember the refusal on that machine for as long as a day. Start Claude Code ten minutes or more after the last check to use the re-enabled default model again.